**Putting off a question from a long-running job**

Yusuf, an analyst, has an MCP (Model Context Protocol) server running a long export as a background task in Claude Code. Midway through, the task popped up a question about which date range to use. He was busy editing something else and hesitated to dismiss it, worried that the server would read the dismissal as a refusal.

Pressing Esc is the right move. Claude Code 2.1.325 (November 13, 2026) changed Esc on a background MCP task's question to mean "answer later". Nothing is sent to the MCP server, and the question stays in `/tasks`.

Yusuf presses Esc and finishes his edit. When he is ready, he runs `/tasks`, finds the waiting question there and gives the server its answer.